**`usage.iterations` reports each advisor call's size**

`usage.iterations` in a Claude Messages API response includes `advisor_message` entries when the beta advisor tool (`advisor_20260301`) has been called. The `output_tokens` value on an entry gives the output size of the corresponding advisor call. Comparing that value with the `max_tokens` set on the tool definition shows how near the call came to its cap. Since the cap applies to every call independently, check each entry against the full cap.